The `cold-start-interview` skill in the `employment-legal` plugin (anthropics/claude-for-legal) includes a migration step. It applies when a populated CLAUDE.md, one with no `[PLACEHOLDER]` markers, sits at the old cache path and no such file is at the config path. Claude is told to copy the file across and tell the user what was migrated.

```
old cache path: ~/.claude/plugins/cache/claude-for-legal/employment-legal/*/CLAUDE.md
config path:    ~/.claude/plugins/config/claude-for-legal/employment-legal/CLAUDE.md
```